# Worked example: one conversation, three outcomes for its thinking blocks

Follow a single Messages API conversation that returns its thinking blocks on every request and sends the `anthropic-beta` value `thinking-binding-controls-2026-08-01`.

**Step 1: upgrade.** The conversation starts on `claude-fable-5-1` and then moves, unedited, to `claude-fable-5-2`. Claude Fable 5.2 can read Claude Fable 5.1's blocks, so the earlier reasoning is kept.

**Step 2: fall back.** A client-side retry sends the next turn to Claude Fable 5.1, which can't read blocks from Claude Fable 5.2. The API drops those blocks and the request succeeds, with no charge for the dropped input tokens. Claude Fable 5.1 then works without that reasoning, so this first turn after the switch can cost more and take longer. A router switch or a classifier refusal fallback to another model has the same effect. Because the beta header is present, `input_transformations` lists each dropped block with `reason: "model_binding_mismatch"`.

**Step 3: edit.** Suppose the conversation had stayed on Claude Fable 5.2 and the code rewrote `system` between requests. Claude Fable 5.2 runs a prefix check on each request, and a change to `system`, `tools` or earlier messages invalidates the thinking that already follows it. Sending that thinking back returns a 400 error:

```text
messages.5.content.0: Invalid `signature` in `thinking` block. The block is bound to a different conversation. Remove the block, or set `thinking.block_binding.prefix_mismatch_behavior` to "drop_block". That setting requires the `thinking-binding-controls-2026-08-01` value in the `anthropic-beta` header.
```

A retry with the same body fails again.

The header therefore has two jobs here: it reports blocks dropped in step 2, and it is required before `"drop_block"` can be set in step 3.